**Q: I assumed Zoom's Unreal API reference is self-contained and fully explains every Meeting SDK method's behavior. True?**

No. The Unreal Reference Map in the Zoom plugin for Claude, kept in Anthropic's knowledge-work-plugins repository, describes a split. Zoom's Meeting SDK for Unreal is a wrapper over the base Meeting SDK, and according to the map, the Unreal API reference notes the wrapper's modifications and new methods relative to base Meeting SDK behavior. For base semantics that are unchanged, it directs developers to the Windows SDK reference.

In practice, a method that the wrapper changed or added is noted in the Unreal reference. When the wrapper left a method's base behavior alone, the Windows SDK reference is where Zoom's Unreal reference sends you.